**Picking a form for MCP authentication from what the server expects**

One MCP server may authenticate with OAuth while another hands out a fixed token. Claude Managed Agents (beta) accommodates both through vaults, where Anthropic manages credentials on the developer's behalf. If the server uses OAuth, the developer stores an MCP OAuth credential, and refreshing happens automatically. If the server expects an unchanging token, the matching choice is a static bearer token. Both count as MCP credentials in the vault.